**Git integration through Model Context Protocol resources**

A developer who integrates an MCP server with Git version control needs a URI scheme for the resources involved, because MCP identifies every resource (data shared with clients as language model context) by URI. Web-available content that clients fetch themselves and filesystem-like content each have their own standard scheme, `https://` and `file://`. For Git, the scheme that the 2026-07-28 Model Context Protocol specification defines is `git://`.